**Double entries on a climbing gym's route-setting board**

A climbing gym displays suggestions from a Claude Managed Agents session on a wall screen. After the Go service behind it reconnects, some suggestions show up a second time. The service already collects past event IDs from `client.Beta.Sessions.Events.ListAutoPaging` into `seenEventIDs`, but its live loop never consults them.

The tail loop, which reads live events from the stream opened with `StreamEvents`, takes four steps in the Go SDK: skip known IDs, record the new one, dispatch by type, and check for a stream error afterwards.

```go
for stream.Next() {
    event := stream.Current()
    if _, seen := seenEventIDs[event.ID]; seen {
        continue
    }
    seenEventIDs[event.ID] = struct{}{}
    switch event := event.AsAny().(type) {
    case anthropic.BetaManagedAgentsAgentMessageEvent:
        for _, block := range event.Content {
            fmt.Print(block.Text)
        }
    }
}
if err := stream.Err(); err != nil {
    panic(err)
}
```

A complete loop also handles the idle status event to decide when to stop.